**When a link can't start Linked billing approval**

Suppose the route that begins Linked billing approval in Claude Platform OAuth (a Beta Service that might not suit production) expects a `POST`. Two steps cover it. First, the page gets a form pointed at that route. Second, because the route redirects to `https://auth.claude.com`, that address is added to the Content Security Policy's `form-action` directive, if the policy has one. Inside the form, with logo, words and styles unchanged, the anchor gives way to `<button type="submit" class="claude-button">`:

```html
<form action="/claude/billing/link" method="post">
  <button type="submit" class="claude-button">
    <!-- logo SVG, omitted here -->
    Link your Claude organization
  </button>
</form>
```